A learning coordinator at a university wants to find colleagues who already use Claude's integrations and could mentor others. The organization-wide totals tell her which tools are popular but not who uses them.

The `group_by[]` parameter of the Claude API's Get Connector Usage endpoint breaks usage out per member:

```
GET /v1/organizations/analytics/connectors?date=2026-03-10&group_by[]=user_id
```

Three dimensions are supported: `user_id` for members, `rbac_group_id` for RBAC (role-based access control) groups, and `product` for product surfaces. An unsupported dimension returns 400, and the parameter takes at most 100 entries. Grouped rows carry the requested dimension values as additional fields, so each row here identifies its member. They paginate like ungrouped responses: she sends the response's `next_page` value back as `page`. The university needs a Claude Enterprise plan and an API key with the `read:analytics` scope.